**Q: What does an abuse decision event look like when it shows up in the Claude compliance activity feed?**

Its type is `abuse_decision_received`, which means an external anti-abuse service reported a consequential decision about a sign-in or sign-up attempt. The sample 200 response for `GET /v1/compliance/activities` in the Compliance API contains one in its `data` array:

```json
{
  "actor": {
    "api_key_id": "api_key_id",
    "ip_address": "ip_address",
    "user_agent": "user_agent",
    "type": "api_actor"
  },
  "decision": "blocked",
  "id": "id",
  "abuse_session_id": "abuse_session_id",
  "created_at": "2019-12-27T18:11:19.117Z",
  "organization_id": "organization_id",
  "organization_uuid": "organization_uuid",
  "type": "abuse_decision_received"
}
```

The sample shows eight fields: `actor`, `decision`, `id`, `abuse_session_id`, `created_at`, `organization_id`, `organization_uuid`, and `type`. The value `"blocked"` is the example given for `decision`.